Over a single weekend, a Python codebase was ported to 165,000 lines of TypeScript with AI agents. Hundreds of agents took part, and the work passed through eight phase gates and three adversarial review rounds. A closing parity check compared the output of every command with the output of the original Python version. Anthropic's July 2026 guide to code migrations with Claude Code credits this port to Mike Krieger, co-lead of Anthropic Labs.